**Q: My understanding is that a rejection email doesn't have to explain why. Does Claude's hiring skill agree?**

Yes. In Anthropic's Small Business plugin, the hiring-screener skill says a decline does not need a reason and should not have an invented one. It asks for a message that is kind, prompt and honest, in that order, carrying a clear no, thanks for the time the candidate spent, and nothing else. Its sample decline shows the length:

```
Hi Sam,

Thanks for applying for the service tech role, and for taking the time.

We're moving forward with other candidates for this one. I appreciate you
putting your name in.

Thanks, Ray
```